**Claude Code quits at launch because the sandbox can't start**

Some Claude Code sessions require Bash sandboxing, for instance when `sandbox.failIfUnavailable` is on. If the sandbox for Claude's shell commands can't start in such a session, Claude Code exits during startup. Users on native Windows or WSL1 should move to running Claude Code in WSL2. In general, resolve whatever cause the error text names, such as `bubblewrap` or `socat` not being installed. The error shown in this situation is `sandbox required but unavailable`.